Live traffic adds one item to the preparation for Enterprise Frontier Safeguards (EFS). Every platform that enables EFS in a workspace already linked to a customer's user profile first looks at what the switch changes, ahead of the Admin API request that attaches the bucket. If the workspace is carrying traffic, that review isn't complete until the platform has also learned when and where Access Transparency turns on.